Before upgrading a Claude apps gateway to Claude Code v2.1.300 or later, look through the Claude Desktop settings in each managed policy of `gateway.yaml` for entries that would stop the upgraded gateway from starting. From that version on, a boot failure follows whenever a `desktop` block contains a key beginning with one prefix. That prefix is `selfHosted`, which appears on keys such as the ones for a self-hosted session host. Remove them first, then upgrade.